**Test connection for a Claude Desktop on 3P gateway**

**Test connection** is the button in the Claude Desktop on third-party (3P) configuration window that sends a test request to the self-hosted LLM gateway. Trying real sessions on the device takes further steps: click **Apply Changes**, click **Save & Restart**, and then send one message in the Claude tab and another in the Code tab. Auto mode checks should be tested as well.